**Four wrong assumptions about the self-hosted Files API**

The Files API on a self-hosted Claude Managed Agents server is a preview feature that needs the `self-hosted-files-2026-12-09` beta. Each belief below sounds reasonable, and each leads to a faulty setup.

**"Our proxy's general settings cover uploads."** File uploads can be both large and slow. Any proxy in front of the server has to be configured to let them pass on `POST /v1/files`.

**"Raising the body size is the whole fix."** Allowing 500 MB bodies is one of four settings. The proxy must also let a request run for 50 minutes, have buffering turned off, and use an idle timeout longer than 10 minutes. An idle timeout of exactly 10 minutes falls short.

**"Everyone on the server shares one pool of uploads."** Suppose Priya uploads a floor plan and Tomás, who has the `user` role, wants it. He reaches his own uploads and the files of sessions that he can read. Priya's plan is available to him only if it is among those session files. The `developer` role has the same limit.

**"Old files stay readable whichever store we leave behind."** This depends on the kind of file store, which is the bucket or directory that holds file contents. A directory is an option for servers on one host. After a move away from a directory, its files return a `500` error, and they keep doing so until the server is switched back to that directory. An earlier bucket differs: the server can go on reading it while it has access.